A tax-season document organizer wants to warn each bookkeeping firm well before its link to Claude billing needs attention. The current code has `3600` hard-coded for short-term access and no date at all for the long-term credential.

Claude Platform OAuth (beta; details can change) caps both. An `access_token` lasts up to 1 hour. A `refresh_token` lasts up to 1 year, measured from the exchange of the authorization code, and refreshing doesn't push that date back. A firm that linked last February therefore reaches the limit this February at the latest, however often the app refreshed in between.

Both figures are upper bounds, so constants are the wrong basis. When a token response includes `expires_in` or `refresh_token_expires_in`, each a number of seconds, the app should compute its expiry times from those fields and schedule the warning from the second one.